For each podcast festival it plans, a Claude-based event agent saves a venue photo, a logo drawing, a schedule web page, a printable programme, a speaker data file and plain notes. The developer wants to know which of these reviewers will see without leaving the eval report.

All six appear in place in the full viewer of the `/claude-api hillclimb` workflow, each with a Hide/Show toggle. The display follows the `kind` of each object in `attachments`:

| `kind` | Display |
|---|---|
| `image`, `svg` | inline |
| `html` | sandboxed scrollable iframe |
| `pdf` | browser's native viewer |
| `json`, `text` | a `<pre>` block |

Anything else, such as a docx or pptx attached as `file`, shows as a download chip. Size matters as well: files under about 2 MB are inlined into `report.html`, while larger ones stay download links. The lite report renders none of these kinds.